**Questions engineers ask about a `design-handoff` spec**

These answers concern the `design-handoff` skill, which ships in the design plugin of Anthropic's GitHub repository anthropics/knowledge-work-plugins and tells Claude how to write developer handoff specs.

*Which screen widths does the spec distinguish?*
The responsive behavior table in the skill's output template has three rows. Mobile is below 768px, tablet runs from 768 to 1024px, and desktop is above 1024px.

*Should touch gestures be covered?*
Yes. Gesture support is one of the skill's interaction specifications, with swipe, pinch and long-press given as examples. The same area includes click/tap behavior and hover states.

*How much detail should an animation get?*
Transitions and animations also fall under interaction specifications, and the skill asks for their duration and easing.

*What should the spec say about accessibility?*
The skill lists focus order, ARIA labels and roles, keyboard interactions, and screen reader announcements as the accessibility content of a handoff.

*Where do exact measurements come from?*
When a design tool is connected, the skill tells Claude to pull exact measurements, tokens and component specs from Figma. Under that same condition, Claude is also told to export assets and generate a complete spec sheet.

*Can the spec be tied to the team's tickets?*
That depends on a project tracker being connected. With one in place, the skill directs Claude to link the handoff to the implementation ticket and to create a sub-task for each section of the spec.